Choosing a Sorbet `# typed:` sigil for a new example of the `anthropic` Ruby gem means matching neighbouring examples of the same kind. Tool runner scripts use `typed: true`, while client and streaming scripts use `typed: strong`. Other scripts built on the `BaseModel`/`BaseTool` DSL (tools, structured output, input schemas) can't type-check today, so they carry `typed: false` or no sigil, and Sorbet checks little in them beyond syntax and constant names. The examples in anthropic-sdk-ruby are executable, use `#!/usr/bin/env ruby`, `# frozen_string_literal: true` and `require_relative "../lib/anthropic"`, and go through lint and type-checking with the rest.